**Our backend creates short-lived tokens for Zoom Cobrowse sessions. I was going to put `ZOOM_COBROWSE_SESSION_TOKEN` in `.env` with the other settings. Is that where it belongs?**

It doesn't belong there. The Cobrowse SDK reference in the Zoom plugin for Claude, found in the `anthropics/knowledge-work-plugins` repository, lists `ZOOM_COBROWSE_SESSION_TOKEN` as a runtime-only value, separate from the standard `.env` keys. Those standard keys are `ZOOM_SDK_KEY`, `ZOOM_SDK_SECRET` and the optional `COBROWSE_BASE_URL`.

The reference's guidance covers your case directly: "If your implementation mints short-lived tokens, store them in memory/cache only." To mint a token is to generate it, which is what your backend does, so hold each token in memory or in a cache and keep it out of the `.env` file.